A first security review the week before go-live, an acceptance bar that keeps moving, and gaps in data access are typical late surprises in enterprise agent projects. They tend to arise because different stakeholder groups expect different things from the agent and want different evidence before launch, which leaves the working team facing one setback after another. The remedy proposed is a repeatable playbook, so that these steps are anticipated and progress toward production continues. That diagnosis comes from Anthropic's forward deployed engineering team, in the article "How Anthropic's engineers turn ideas into AI agents."